**`resumption` is off. Am I clear to add the fallback middleware?**

*Experienced SDK user here. I know that Claude's client-side fallback clashes with Resumable Messages, so I made sure we never turn on `resumption`. Is that the only thing to check?*

There is a second one. Client-side fallback, the beta SDK middleware that retries a refused request on the next model in your list, is incompatible with Resumable Messages in two forms. One is having `resumption` turned on, which you have covered. The other is the automatic resume that the SDK helpers provide. The middleware can't be combined with either, so look through your code for use of the helpers' automatic resume too. Because the middleware is set on the client and covers every request that client sends, review all of that client's calls.